# Launching Chat, Video and Scheduled Callback: A Comparison

Channels in the Zoom Contact Center Android SDK all launch with `fetchUI()`, but they differ in what comes before that call. The differences below follow the Android SDK lifecycle guide in the partner-built Zoom plugin, which is published in Anthropic's knowledge-work-plugins repository on GitHub.

| Channel | Before `fetchUI()` | Login |
|---|---|---|
| Chat or ZVA | Call `login()` | Called by the app |
| Video | Configure preview and auto-join options as needed | Typically internal |
| Scheduled callback | Initialize with `apiKey` | No login step is listed |

**Chat and ZVA.** These two channels share one launch sequence, and its order is fixed in the guide: `login()` comes first and `fetchUI()` follows.

**Video.** An app launching video adjusts its preview and auto-join options where it needs to, then calls `fetchUI()`. Login is described as typically internal for the video flow, so the listed steps contain no separate `login()` call. The word "typically" is the guide's own qualifier.

**Scheduled callback.** Here the distinguishing detail is the identifier used at initialization. The channel is initialized with an `apiKey`, and `fetchUI()` launches it.

## How the item relates to launch

Initialization uses a `ZoomCCItem`, the object handed to the channel service. According to the guide, it holds `sdkType`, `serverType`, one of `entryId` or `apiKey`, and campaign fields when they are required. Of the two identifiers, `apiKey` is the one named for scheduled callback.